A solutions architect is sketching three pieces of software for a clinic network: one that patients open, one that doctors and nurses use, and one that runs on a server by itself. She wonders whether they should all ask for access in the same way. In SMART on FHIR, the OAuth 2.0-based authorization framework for FHIR APIs, they use different scope types, as smart-auth.md in the fhir-developer skill of Anthropic's Claude for Healthcare plugin lays out.

Scopes starting with `patient/` are for patient-facing apps and require a `patient` launch context. Scopes starting with `user/` are for provider-facing apps and depend on the user's access permissions. Scopes starting with `system/` are for backend services and depend on a pre-configured policy. Each of her three pieces matches one prefix, and each prefix draws its context from a different place.